**How a Claude Code mod's `Code` element draws a diff**

The `Code` element of a Claude Code mod, given `format: 'diff'` and unified diff hunks in `source`, draws line numbers in place of the `@@` line. Removed lines are shaded red and added lines green. Where a removed line and an added line are alike, the words that changed get a stronger shade. For this JavaScript call, `that runs code` is the part with the stronger shade:

```javascript
Code({
  format: 'diff',
  source: '@@ -1,3 +1,3 @@\n # Mods\n-A mod is a plugin.\n+A mod is a plugin that runs code.\n Read on.',
})
```

The VS Code extension shows `source` as plain text, without line numbers or diff shading.